Datadog, Dynatrace, and New Relic are partner platforms that can receive OpenTelemetry traces from the Claude API and the Anthropic SDK. Datadog provides AI-powered observability and security. Dynatrace describes itself as observability built for the age of AI. New Relic is an intelligent observability platform. All three accept the OpenTelemetry Protocol (OTLP), which carries the traces, each a full record of one request.